Nadia copied a script that inspects tool calls so it could also handle Claude Code's approval requests. It crashes looking for a call ID that isn't there.

Her original was a `PreToolUse` hook, and the copy is a `PermissionRequest` hook, which runs when Claude Code is about to ask permission. It receives `tool_name` and `tool_input` like `PreToolUse`, but without `tool_use_id`. A command hook reads this JSON on stdin:

```json
{
  "session_id": "abc123",
  "transcript_path": "/Users/.../.claude/projects/.../00893aaf-19fa-41d2-8238-13269b9b3ca0.jsonl",
  "cwd": "/Users/...",
  "permission_mode": "default",
  "hook_event_name": "PermissionRequest",
  "tool_name": "Bash",
  "tool_input": {
    "command": "rm -rf node_modules",
    "description": "Remove node_modules directory"
  }
}
```

Removing the `tool_use_id` lookup fixes the crash. For an MCP tool, the input also includes the `mcp_server` object, and an optional `permission_suggestions` array can appear.